`agent_with_overrides`, the session-creation form in Claude Managed Agents (beta) that swaps parts of an agent's configuration for one session, has a limited reach in multiagent sessions. The overrides take effect on the coordinator agent and on its `{type: "self"}` copies, which are copies of the coordinator itself. They do not extend to roster agents that are referenced by ID. Each of those always runs with its own configuration as it was created, whatever the session's override specifies.